`inferenceCredentialKind`, shown as "Credential kind" in Claude Desktop on 3P (the app's third-party deployment), selects the source of the credential. It is an enum that has existed since version 1.8555.0, and it takes one of six values: `static`, `helper-script`, `interactive`, `vendor-profile`, `workforce` or `external-idp`. Once the key is set, the app uses only the named source and does not fall back to any other.